Pluto's Structure & Identity decision, in the Claude Academy example of a Claude Enterprise rollout, has three parts: one organization; groups aligned with the org chart, plus a cross-unit Engineering group; and a dedicated payments-eng group. The single organization keeps all five business units in one rollout and one usage pool. The payments-eng group isolates the settings of the regulated function, Payments & Trust, so Pluto does not need a second organization.